**Q: A coworker mentioned a "discover-brand" command for Claude Cowork. Who makes it, and what does it do?**

The slash command is `/brand-voice:discover-brand`, and it is part of the Brand Voice plugin. Tribe AI built that plugin for Claude Cowork, and it is published in the anthropics/knowledge-work-plugins GitHub repository under `partner-built/brand-voice`. When run, the command looks through the enterprise platforms you have connected, finds brand materials there, and produces a discovery report. Its own description reads "Search connected platforms for brand materials and produce a discovery report". The simplest way to start it is with no argument:

```
/brand-voice:discover-brand
```